**Runbook: using the `ant` CLI 2.0.0 on a shared operations host**

`ant` is the command-line tool for the Claude API, and version 2.0.0 is the first to use API version `2026-10-21`. On a host where several engineers log in, how a credential reaches the tool matters: a value given as a command-line argument is visible in process listings and is saved in shell history. For that reason 2.0.0 no longer accepts `--api-key <key>` or `--auth-token <token>`.

**If an old alias fails.** An alias such as `ant --api-key "$KEY" models list` stops with `flag provided but not defined`. Anyone who ran v1.27.0 or a later v1 release saw a deprecation warning for both flags before the removal.

**Supported routes for an API key**

1. Export it for the session:

   ```bash
   export ANTHROPIC_API_KEY="$KEY"
   ant models list
   ```

2. Pipe it from a secret manager:

   ```bash
   op read op://vault/anthropic/api-key | ant --api-key-stdin models list
   ```

3. Run `ant auth login`.

**Supported routes for an authentication token.** Set `ANTHROPIC_AUTH_TOKEN`, or pipe the token into `--auth-token-stdin`.

**A limit on the piped route.** Both `-stdin` flags consume everything on standard input. Nothing is left over for a request body, so a command that takes its secret from a pipe has to get its body from flags.

**Reading the status output.** `ant auth status` now refers to these credentials as `ANTHROPIC_API_KEY` and `ANTHROPIC_AUTH_TOKEN`. Earlier releases printed `--api-key / ANTHROPIC_API_KEY` and `--auth-token / ANTHROPIC_AUTH_TOKEN`. The same shorter names appear in the first-run prompt of `ant apply` and in the note about multiple authentication sources, so any script that matches the old text needs updating.